To have Claude Cowork pull information straight from a business system, for example a renewal book from a CRM or call sentiment from Gong, a user links that system to Cowork and decides what permissions and access it gets. These links are called connectors, and the place to add them is the Connectors page, reached through Customize → Connectors.